**What does "migration log" mean versus "server log" in self-hosted Claude Managed Agents? I use Docker Compose and assumed there was only one log.**

There are two, and they cover different stages of startup. Before your servers start, a migration changes the database schema, and the migration log records that step. The server log records what happens after it.

One command prints both on Docker Compose. Change to the Compose directory, meaning the one that holds `docker-compose.yml`, and run:

```bash
docker compose logs migrate cma-server
```

Look at the migration output for problems with the schema change, and at the server output for anything that went wrong later.